**Draft for me**

**Draft for me** is a control in Claude Desktop's Code tab that has Claude suggest instructions based on the files in the session's folder. You use it in a local session when **Instructions**, on the **Environment** card of the session details panel beside the chat, is empty. Viewing and editing instructions from that card requires Claude Desktop v18.19841.0 or later and a Pro, Max, Ultra, Team, or Enterprise plan.